**The resumption token after a refusal (Resumable Messages, beta)**

The resumption token is what lets another model pick up a turn that Claude refused, when the Claude API request enabled Resumable Messages (beta header `resumption-2026-10-08`). Claude might write half of a long report and then decline to continue, and a different model might then be able to take over. The resumption token replaces the fallback credit token and gives the same credit. At a `refusal` stop, or when the request uses server-side fallback, the Resumable Messages rules win wherever they differ from the general rules for refusals and fallback.